**How to sanity-check a run of the Gate expense-approver example**

These steps apply to "Gate, expense approver", an example in the Claude Managed Agents cookbooks, which are part of Anthropic's claude-cookbooks GitHub repository. Claude Managed Agents is Anthropic's hosted runtime for stateful agents that use tools, and in this example the agent reviews expense receipts.

1. **Find the inputs.** Open the folder `managed_agents/example_data/gate`. The rules are in `policy.yaml`, and the items to be judged are the twelve sample receipts in `inbox/receipts.jsonl`. These files are the data for `CMA_gate_human_in_the_loop.py`.

2. **Know the two custom tools.** Each receipt is measured against the policy. Clear approvals and clear rejections both go through `decide()`, while anything ambiguous goes through `escalate()`.

3. **Tally the decisions after the run.** Group the results under the three labels the example uses: `approve`, `reject` and `escalated`.

4. **Compare the tally with the stated expectation.** The example's README says that "A healthy run produces a mix of `approve`, `reject`, and `escalated` decisions, never all of one lane." A lane here means one kind of decision.

By that standard, twelve approvals in a row would not count as healthy, and neither would twelve rejections. The same holds for a run in which the agent sent every receipt to `escalate()`, because all twelve results would then share one lane.